**`switchModelsOnFlag` set to `false` in Claude Code**

Setting `switchModelsOnFlag` to `false` in your settings file makes Claude Code ask you what to do each time a safety classifier flags a request.

```json
{
  "switchModelsOnFlag": false
}
```

At a flagged request that would switch models, Claude Code pauses and offers two options: switch to the fallback model, or edit the prompt and retry. The equivalent menu route is `/config`, then **Switch models when a message is flagged**, then **Ask each time**. No prompt appears when the flagged category has no fallback model, in non-interactive mode, or in subagents started with the Agent tool.